A Claude Platform user profile, which represents one end customer who uses Claude through a developer's product, holds two kinds of data. The first is whatever the developer sends about that customer. The second is any program status or enforcement status that Anthropic sets. Conversation content is not part of a user profile, and nothing beyond those two kinds of data is contained in it.